**Design note: two network paths out of an MCP App in Claude**

An MCP App, the interface an MCP connector shows inside a Claude conversation, produces two kinds of traffic, and access rules should treat them separately.

**Path one: MCP tool calls.** Claude's backend proxies these. They egress from Anthropic's published IP ranges and never originate on the user's device.

**Path two: direct requests.** Loading bundles and images, or calling your own API from client-side code, happens straight from the user's device. On iOS these requests follow WebKit's tracking prevention, which omits the `Referer` header on cross-origin subresource requests in both Safari and the Claude iOS app (WebKit bugs 206521 and 179053). The missing header affects this path.

**Consequence.** A server that requires `Referer` turns away iOS users of an app that works elsewhere. `Origin` is the header to allowlist on, since WebKit sends it and the app's requests carry one under `claudemcpcontent.com`. The configuration accepts an `Origin` matching `*.claudemcpcontent.com` and answers with a corresponding `Access-Control-Allow-Origin` header.

**What the wildcard exposes.** Other connectors' MCP Apps match the same pattern, so they can read any response it permits. Sort endpoints accordingly:

* Public files can use the pattern.
* An API can use it if it requires a token that your app adds to each request and returns `Cache-Control: no-store`.
* Any other endpoint should not use it.

In the permitted cases, the response must not include `Access-Control-Allow-Credentials`.